# Troubleshooting: an MCP client never receives `notifications/tools/list_changed`

**Applies to:** Model Context Protocol (MCP) clients and servers on protocol version 2026-07-28.

**Symptom:** A client is connected to an MCP server but sees no `notifications/tools/list_changed` message, the notification that reports a change in the server's available tools.

**Check 1: Did the client subscribe?** Being connected is not enough, because change notifications are opt-in. The client must open a long-lived notification stream with a `subscriptions/listen` request and name the wanted event types in its `notifications` filter.

**Check 2: Does the filter ask for this event?** The server sends the tool list notification only to clients whose filter contained this entry:

```json
"notifications": {
  "toolsListChanged": true
}
```

**Check 3: Does the server offer it?** The notification is available only from servers that declared `"listChanged": true` in their tools capability.

**Check 4: What did the server agree to?** Read the `notifications/subscriptions/acknowledged` message. Its `notifications` field lists the part of the requested filter that the server will honor and leaves out unsupported types. An accepted request for tool list changes has params like these:

```json
{"_meta": {"io.modelcontextprotocol/subscriptionId": 4}, "notifications": {"toolsListChanged": true}}
```

If `toolsListChanged` is missing there, the server did not agree to deliver that event type.

**Check 5: Did anything change?** Notifications are event-driven. The server chooses when to send them according to its internal state changes, so a quiet stream can mean that the tools have stayed the same.

**If every check passes:** The notification may have been lost. MCP does not guarantee that each notification is sent or received, particularly across transport reconnects. The client should also poll, sending `tools/list` to keep its results fresh.